A successful call to `POST /v1/compliance/review/cases/{case_id}/respond` on the Claude API gives back the compliance review case, the record of flagged messages being reviewed. In the example 200 response, `id`, `organization_id` and `workspace_id` are identifiers, and `created_at` and `updated_at` are timestamps. The response also has `enforcement_action`, `enforcement_actions`, `policy_categories` and `status`, plus `transcripts`, whose items hold `item_id` and `user_profile_id`. Its `type` field reads `"compliance_review_case"`. This object, returned by the beta Respond to Review Case endpoint, is named `BetaComplianceReviewCase`.